**Q: No Microsoft 365, no memory. What changes in supplier-quote-request?**

The Claude for Manufacturing skill has a fallback for each:

- **M365 document library:** Claude asks for the drawing and specification as uploads, and everything downstream is unchanged.
- **M365 mail:** email drafts are handed back to the buyer, as always, because nothing is sent with or without mail access. Bids are pasted or uploaded, and no supplier reply is looked for.
- **Memory:** the response tracker, which follows each supplier against the due date, is printed on every run and not stored. Claude is told to say so and to ask for the tracker to be pasted back next time.